`Anthropic::Client`, the client class of the Anthropic Ruby SDK for the Claude API, is threadsafe, so several threads can share one instance. Forking carries a condition: an instance is fork-safe only when it has no in-flight HTTP requests. The thread guarantee belongs to the client class. Other classes in the Ruby SDK, unless otherwise specified, have no locks protecting their underlying data structures.